### We already have an HTTP wrapper. Reuse it?

*Our codebase routes all outbound calls through a `requests` helper. For reading events from Claude Managed Agents sessions, should I extend that helper or bring in the `anthropic` package?*

Bring in the package (`pip install anthropic`). For receiving session events in Python, the Anthropic SDK is recommended over raw `requests` or `httpx`. Its `client.beta.sessions.events` namespace gives you both ways of reading:

```python
events = client.beta.sessions.events.list(session_id=session.id)  # poll

with client.beta.sessions.events.stream(session_id=session.id) as stream:  # live
    for event in stream:
        print(event.type)
```

If you extend your helper anyway, watch the timeouts. `timeout=(5, 60)` and `httpx.Timeout(120)` are per-chunk read timeouts that reset on each byte, so a trickling response can hang indefinitely. You would need a loop-level `time.monotonic()` check or `asyncio.wait_for()` for a firm deadline.